**Built-in retry policy of the `anthropic` Python package**

The built-in retry policy of the Anthropic Python SDK resends a failed Claude API request up to two times, so one call can make three attempts in total. It needs no configuration. The policy applies only to certain errors:

- Connection errors
- Timeouts
- 408 Request Timeout
- 409 Conflict
- 429 Too Many Requests
- 5xx server errors

Two retries is the default value, and the `max_retries` option changes it.